# Memo: correcting our Access Transparency coverage map

**To:** Platform team
**Re:** Four cells marked "on" in the draft map

The draft map shows where Access Transparency, Anthropic's record of its personnel viewing our covered content, is expected to be active across the organizations under our parent organization. Four entries rest on wrong assumptions about customer-managed encryption keys (CMEK).

**Research organization (Claude Platform, three workspaces).** The plan attaches a key to one workspace, yet all three are marked. On Claude Platform, Claude Platform on AWS, and Claude Models on Google Cloud (Anthropic managed), attaching a key turns the feature on only for the workspace that receives it. Organization-wide activation through a key belongs to Claude Enterprise, and there it doesn't cover content in claude.ai. The cases are checked in order and the first fit wins. Ahead of both stands the organization that carries customers' traffic when offering them Enterprise Frontier Safeguards, where a key doesn't enable the whole organization and activation happens one workspace at a time.

**Sibling organization.** It was marked because it shares our parent organization with Research. A key attached in one organization turns nothing on for the others under the same parent.

**Tools organization.** It has Enterprise Data Controls, which includes approval for Access Transparency, as Enterprise Frontier Safeguards does. Approval alone doesn't enable the feature, so that fact can't justify the mark. Organizations with neither offering request approval from their Anthropic account representative.

**Legacy organization.** Its key is already attached, but Access Transparency might not be on there. Change the cell to "unknown" until our Anthropic account representative has checked.